**Q: Can Claude Code subscribe to events from an MCP server, or is that not a thing yet?**

It can, as a beta. Claude Code 2.1.349 (December 16, 2026) added subscribing to events from MCP servers, the servers that connect to Claude Code through the open MCP standard. The feature shipped as an opt-in beta on the Pro, Max and Ultra plans, so you have to opt in before using it. A day later, version 2.1.352 (December 17, 2026) changed these subscriptions so that they no longer ended after 30 minutes in Remote Control, VS Code and Claude Desktop sessions. Run `claude --version` to see which release you have. Beta feedback goes to https://github.com/anthropics/claude-code/issues.